`"mcp"` in the `strictPluginOnlyCustomization` array, a Claude Code managed setting, stops MCP servers in `~/.claude.json` and `.mcp.json` from loading. Claude Code keeps loading servers from `managedMcpServers`, claude.ai connectors, `--mcp-config` servers, and servers from plugins other than skills-directory plugins (the plugin folders users keep under `~/.claude/skills/` or `.claude/skills/`). If the organization also deploys `managed-mcp.json`, that file's exclusive control decides which servers load.

```json
{
  "strictPluginOnlyCustomization": ["mcp"]
}
```